Each security control on the Security posture page can carry an attestation that the organization records. When that attestation changes, the place to look is the Activity Feed of Anthropic's Compliance API, whose entries can also be sent on to a security information and event management (SIEM) system. Silence in the feed is not evidence of a quiet period, since it does not capture every change. The entries that it does write for attestation changes have the type `org_security_control_attestation_updated`.